**Re-sync**

**Re-sync** is an action in claude.ai organization settings, on a Team or Enterprise plan, that syncs a plugin marketplace immediately. An Owner selects it. Afterward, members get the plugin version that is on the repository's default branch, with no need to wait for someone to push. The marketplace here is the Git repository that lists the organization's own plugins and that was added in organization settings.